The instruction to "flag which map to a Linear roadmap item versus net-new" tells Claude Cowork to compare customer feedback themes against the team's existing plan. As a result, the Voice of Customer brief arrives already divided into two groups: themes that validate what the team planned, and themes that show what the plan missed.